**"Also check the staging logs," typed during a long job**

Claude has ended its turn, a slow custom tool is still open, and the user adds a request. With nothing finished, forward the request normally; the call continues to run. With output on hand, build one message that has the results first, in whichever order, and the user's words after them. For Claude Haiku 5.5, send the output alone, get the response, and only then send the words. These are the Claude API's rules for combining user text with late results of async tools.